The quickstart for Claude Managed Agents presents the minimal end-to-end code path, and that path has four stages in a fixed order:

```
agent -> environment -> session -> stream
```

The agent comes first and the environment second. A session follows those two, and the stream is the last stage. Vaults, although part of the product's overall architecture, do not appear as a stage in this minimal sequence.